A professor reviewing a student's memo scaffold wants to see at a glance whether each case came from a research database, the web, the model's memory or her own case file.

The memo skill in the legal-clinic plugin of Anthropic's claude-for-legal repository tells Claude to tag every suggested citation with its origin. Citations retrieved from a legal research connector are marked `[Westlaw]`, `[CourtListener]` or the name of the MCP tool that retrieved them. Those found by web search are marked `[web search — verify]`. A citation recalled from training data gets `[model knowledge — verify]`. Anything supplied by the supervising attorney or the case file is marked `[user provided]`. A case the professor put in the file herself therefore shows `[user provided]`, while one Claude recalled without a tool shows `[model knowledge — verify]`.